**After Claude helps me build a skill in Cowork, what do I actually end up with, and where does it go?**

You get a skill folder that is ready to install. It contains the SKILL.md file, which holds the instructions for what the skill does, when to use it and how, along with any other files that the skill needs: assets (raw materials like templates), references (examples of good output) and scripts (code for repeatable steps). Building and installing are separate steps, so the folder still has to be installed. Once that is done, you can find it in your skills in Claude Cowork.